A customer-support chatbot company has recently begun offering Enterprise Frontier Safeguards (EFS) to some accounts. Many accounts aren't on it: an airline gets zero data retention (ZDR) instead, and a furniture shop has neither program. To simplify deployment, an engineer proposes sending everyone through the new workspace that has EFS on.

Claude Platform assigns these customers different routes. Requests for a customer who gets ZDR instead of EFS go through the workspace for ZDR traffic, which covers the airline. Requests for a customer with neither EFS nor ZDR go through the workspace without EFS, which covers the furniture shop.

The single-workspace shortcut also risks failures: until Anthropic approves a customer's user profile for EFS, it can refuse that customer's requests in a workspace with EFS on.